**`serverCertSecret` installs: seven steps to a new MCP tunnel CA**

`serverCertSecret` in the Helm values marks a Claude Enterprise MCP tunnel whose server certificate you supplied. Such installs, Docker Compose installs with a supplied certificate, and every `kubectl apply` or Kustomize install change certificate authority (CA) this way, after preparing for the replacement:

1. Record the old CA's fingerprint.
2. Create the new CA.
3. Add it to the tunnel with an Owner.
4. Deploy a certificate from the new CA.
5. Stop serving the old certificate.
6. Test the tunnel.
7. Revoke the old CA.